"Life is too short for misaligned work" is the reason given for choosing a research project that matches the scientist's values. A companion principle asks that the scientist's wording make clear which evaluation framework applies, such as basic science, technology development or invention. The two appear as "Match Project to Values" and "Align Communication" in the Optimization Function Selection skill, part of the bio-research plugin in Anthropic's knowledge-work-plugins GitHub repository.